**Q: I've got one handbook and a stream of different questions about it. What's a clean way to structure this in Python without uploading again each time?**

Upload the handbook to the Claude API's Files API once, then write a function that pairs a document block, which names the stored file, with a text block holding the question. In this Anthropic Python SDK code, `client` is `anthropic.Anthropic()` and `file_id` is the ID returned by the upload:

```python
def ask(question):
    content = [
        {"type": "document", "source": {"type": "file", "file_id": file_id}},
        {"type": "text", "text": question},
    ]
    return client.messages.create(
        model="claude-opus-5-5",
        max_tokens=4096,
        messages=[{"role": "user", "content": content}],
    )

leave = ask("How many weeks of parental leave do employees get?")
vacation = ask("Can I carry unused vacation days into next year?")
```

Both calls reuse one file ID. The handbook counts as input tokens in each call.